**Decision guide: fix it, re-run it or ignore it in the StockPilot workshop**

StockPilot is the Code with Claude 2026 workshop in which learners decompose an inventory agent and run evals after each change. Its `.claude/CLAUDE.md` explains what common messages mean, and they call for three kinds of response.

**Fix the setup.** `error: agent 'starter' not deployed` is resolved by running `uv run deploy starter`. `FileNotFoundError: data/products.csv` is resolved by `uv run seed`. `anthropic.AuthenticationError` indicates that `.env` has no `ANTHROPIC_API_KEY` set. A missed redeploy belongs in this group too: after any edit to `agents/starter/agent.py`, run `uv run deploy starter` before the evals, because Claude Managed Agents holds the agent config on its servers and does not pick up local edits. The exception is `--agent before`, the read-only reference agent, which runs locally on the raw Messages API and needs no deploy.

**Re-run the task.** A line of the form `infra: ... (retried N×)` in eval output reflects transient API overload and is not a code bug. The `--task` flag makes it possible to repeat only the affected work:

```bash
uv run evals --agent starter --task F3
uv run evals --agent starter --task F1,F2,F3
```

Without the flag, `uv run evals --agent starter` runs all 12 tasks and takes about 5-8 minutes. `uv run evals --compare starter` sets the before agent against the starter agent.

**Leave it alone.** A `?` in the tokens column means usage capture raced, and the result still counts as valid. F3 PASS-SLOW means the agent answered correctly but went over the token budget, which is baseline behavior. A `preview unavailable` note on deploy means a research-preview feature is not enabled for the key. The note is harmless and the deploy succeeded.